**New admin here. People keep saying "connector" and "skill" about Claude, and I can't tell them apart.**

One supplies data and the other supplies method. A connector makes your data accessible to Claude by giving it access to the tools your teams already use, such as Google Drive, Slack, Salesforce or GitHub. A skill is a set of instructions that tells Claude how to perform a specific task. Skills are not limited to small jobs: they work for simple tasks and for multi-step workflows. So if the goal is for Claude to reach information in Salesforce, you need a connector. If the goal is for Claude to follow your team's procedure for a task, you need a skill.